"Building Products on Claude Opus 4.7," Anthropic's on-demand webinar with Solve Intelligence and Blitzy, shows how those two companies use Claude to power AI experiences inside their products. The work it presents spans two domains: intellectual property and the full software development lifecycle. Anthropic describes the session as an inside look at these uses and calls the two areas "frontier domains."